**`{"type": "adaptive"}` keeps thinking through a refusal fallback**

Sending adaptive thinking on the request preserves thinking when the Claude SDKs' beta client-side refusal fallback middleware retries a refused request on another model:

```json
{"thinking": {"type": "adaptive"}}
```

If the request has no `thinking` field, the retry has none either, and the fallback model's default takes over. For Claude Opus 4.8, that default is no thinking.